Claude Opus 5.6 and Claude Sonnet 5.6 are two Anthropic models whose availability was announced in the Claude changelog on claude.com. Anthropic described them as "smarter models for everyday coding and professional work" and said they improved on their predecessors, Claude Opus 5.5 and Claude Sonnet 5.5. The improvement Anthropic claimed covered two areas: coding and professional work.